**`event.type` as the switch in a Managed Agents stream loop**

`event.type` identifies each item on a Claude Managed Agents event stream, and a Python loop dispatches on it. Six values give a loop its basic structure: one for text, three for tool activity, and two for session status.

```python
for event in stream:
    if event.type == "agent.message":
        ...  # the agent's text
    elif event.type == "agent.custom_tool_use":
        ...  # custom tool call
    elif event.type in ("agent.tool_use", "agent.mcp_tool_use"):
        ...  # may need confirmation
    elif event.type == "session.status_idle":
        if event.stop_reason.type != "requires_action":
            break
    elif event.type == "session.status_terminated":
        break
```